# Worked example: upgrading an async streaming client in Java

A team's application streams responses with the Anthropic Java SDK through `AsyncStreamResponse` and pages through lists with `AutoPagerAsync`. It runs on Java 11 with SDK version 3.16.0, and the team traces what a move to 3.19.0 changes.

**Normal streaming.** The upgrade passes through 3.17.0 (2026-12-03), which sped up the decoding of streamed events and of unions with many variants, and parsed timestamps without throwing exceptions first. That version also added the `organization_url_fetch_disabled` error code and the beta analytics list of projects in the new projects experience.

**A user leaves before the response arrives.** The application closes the `AsyncStreamResponse`. Version 3.19.0 (2026-12-09) made this abort the HTTP request, and did the same for an `AutoPagerAsync` closed while still waiting. The abort needs Java 9 or later, which Java 11 satisfies. The release also started calling the handler's `onComplete` in the early-close case, so the team checks that its `onComplete` code copes with a stream that delivered nothing.

**A supervisor cancels the completion future.** The application cancels the future from `onCompleteFuture()`. Under the old version the stream or pager ran on to its end; 3.19.0 made this cancel close it.

**A chained call is canceled.** Some non-streaming calls keep only a future derived from the method's `CompletableFuture`. As of 3.19.0, canceling the derived future aborted the request as well, again on Java 9 or later.